**Coming from tools that just run when the model calls them, I'm confused: with Claude's text editor tool, who picks the action and who performs it?**

Claude picks, and your code performs. The text editor tool (`str_replace_based_edit_tool`) is client-side, meaning it runs in your environment. Through the Messages API, Claude selects one of four commands, `view`, `str_replace`, `create` or `insert`, and sends it as a tool use request. For example, this request asks for a directory listing:

```json
{
  "type": "tool_use",
  "id": "toolu_02B19r91rw91mr917835mr9",
  "name": "str_replace_based_edit_tool",
  "input": {"command": "view", "path": "src/"}
}
```

Your application reads `command`, does the file operation, and sends the outcome back so Claude can decide on its next step.